The instruction file for Elena's hospital-scheduling app has grown into one long document that five developers edit, covering styling, database habits, testing and security together. Nobody enjoys maintaining it, and guidance about API handlers fills Claude's context even during front-end work.

Claude Code offers the `.claude/rules/` directory for larger projects like hers. Instructions can be split across multiple files there, which keeps them modular and easier for a team to maintain than a single CLAUDE.md instruction file.

A rule can also be scoped to particular file paths, so it enters context only when Claude works with matching files. That cuts noise and saves context space. Elena scopes the API rule with a `paths` field in YAML frontmatter at the top of the file:

```markdown
---
paths:
  - "src/api/**/*.ts"
---
```